The agent in a real estate listing tool announces that the brochure is written, yet the app, which checks for files the instant the run pauses, sometimes finds nothing and reports a failure.

This is a matter of timing in Claude Managed Agents. Files that the agent wrote to `/mnt/session/outputs/` can take a few seconds to be listed after the session goes idle, the status signalled in the C# SDK by `BetaManagedAgentsSessionStatusIdleEvent`. A listing made right after that event may be incomplete. When an expected file is missing, the app should wait briefly and retry the same call:

```csharp
var files = await client.Beta.Files.List(new() { ScopeID = session.ID, Betas = ["managed-agents-2026-04-01"] });
```

The retry keeps the `Betas` value, which `ScopeID` needs. Once the brochure appears in `files.Paginate()` with `Downloadable` true, it can be fetched with `client.Files.Download(file.ID)`.